**Q: I'm new to MCP auth. My client got a 401 from a server, but the response doesn't say where to look next. What do I do?**

Probe the well-known metadata path. SEP-985, a Model Context Protocol (MCP) proposal created on 2025-07-16, introduced this fallback for two cases: the 401 Unauthorized response has no WWW-Authenticate header, or the header lacks the `resource_metadata` parameter. In either case, the client sends this request to the MCP server:

```
GET /.well-known/oauth-protected-resource
```

A successful response contains the protected resource metadata, including the authorization server's URL. If no metadata is found there, the flow has the client abort or use pre-configured values. SEP-985 has Final status and records the design as it was accepted, so check the current MCP specification for later changes.